**My dad uses big text on his iPad and mixes up some colors. Will a widget made by Claude be readable for him?**

Custom Home Screen widgets in Claude for iOS respond to the device's text size. When it's set above the default, the widget's text gets larger wherever there's room. At accessibility text sizes, a large widget shows less content in larger text. For colors that are hard to tell apart, he can ask Claude to add words or symbols, in the chat where the widget was made. The feature is in beta on the Pro, Max, and Ultra plans and needs iPadOS 26.4 or later on an iPad.